Moving a personal Claude account to a Team or Enterprise organization brings much of the user's work directly into the organization's workspace, with no data export needed. The move is for users who are joining such an organization. It is possible only when the personal account and the organization use the same email address, and not everything moves.